**Am I right that a Zoom chatbot message's `content` is a header plus a list of typed blocks?**

Yes, that is how the Chatbot API example in the Zoom plugin's Team Chat skill (partner-built, in Anthropic's knowledge-work-plugins repository) structures it. `content.head` has a `text` and a `sub_head` object with its own `text`. `content.body` is an array of components, each identified by `type`: `message` carries plain `text`, `fields` carries `items` of `key` and `value` pairs, and `actions` carries button `items` with `text`, `value` and `style`.

```javascript
content: {
  head: {
    text: 'Build Notification',
    sub_head: { text: 'CI/CD Pipeline' }
  },
  body: [
    { type: 'message', text: 'Deployment successful!' },
    {
      type: 'fields',
      items: [
        { key: 'Branch', value: 'main' },
        { key: 'Commit', value: 'abc123' }
      ]
    },
    {
      type: 'actions',
      items: [
        { text: 'View Logs', value: 'view_logs', style: 'Primary' },
        { text: 'Dismiss', value: 'dismiss', style: 'Default' }
      ]
    }
  ]
}
```